**Surely there's a flag that lets a Claude API batch request run tools? I can't find it.**

No such flag exists. Every batch request is single-shot, so there is no tool loop in the middle of a batch in which Claude calls a tool, receives the result and continues. The workaround is structural. If you can tell in advance what the agent would look up, your code can pre-fetch those inputs, place them in the prompt, and send the job as one flattened request that batches normally. This works only sometimes. Flattening is an architecture decision, not a parameter, and it changes how the model reasons about the task, so compare the flattened version with the interactive one on your evaluation set before switching.